`allowed_ips`, nested under `upstream`, extends `mcp-proxy` in the Claude Enterprise MCP tunnel stack to another address range. Enter the narrowest range that covers the server, next to the private ranges still in use:

```yaml
upstream:
  allowed_ips:
    - 10.0.0.0/8
    - 100.64.12.0/22   # example: a cluster Service range outside RFC 1918
```

On Helm, indent the lines under `gateway.config` in `values.yaml`. On Docker Compose, place them at the top level of `config/mcp-proxy.yaml`. Merge them into any existing `upstream` key so that there isn't a second one, then apply the change.